Colleagues keep asking Beatriz, the office manager at a translation agency, how close they are to their Claude allowance. She wants one view that shows, for every person, the cap that applies and how much has been used so far.

List Effective Spend Limits in the Claude API provides both numbers. It lists each organization member's effective spend limit together with their period-to-date spend, the amount spent so far in the current period.

```
GET /v1/organizations/spend_limits/effective
```

This differs from the plain listing at `GET /v1/organizations/spend_limits`, which lists the organization's spend limits. The `effective` path is organized by member, and it pairs each member's limit with spending. That pairing lets Beatriz's developer build a simple table with one row per person, the effective limit in one column and the period-to-date spend in the next.